**What does `strict` mean on a Claude Code marketplace plugin entry?**

I keep seeing `"strict": false` in examples. I never set it. Am I running non-strict?

**Answer:** No. `strict` is a boolean on a plugin entry in `marketplace.json`, and it defaults to `true`, so leaving it out gives you strict mode. It sets whether the plugin's own manifest, `plugin.json`, is the definitive source for the plugin's components.

It matters when the fetched plugin has a `plugin.json` and the entry also declares component fields: `commands`, `agents`, `skills`, `hooks`, `outputStyles`, or `themes`. When a plugin has no `plugin.json`, the entry is the manifest regardless of `strict`. One case that requires `"strict": false` is an entry that sets `headersHelper`.